**Holding every device at one marketplace version**

To hold devices at one exact version of your plugin catalog in Claude Desktop on 3P, choose the field that matches the marketplace's `source`. For a catalog hosted over HTTPS (a `url` source), put the hex SHA-256 of `marketplace.json` in `manifestSha256`. For a git repository, put a full 40-character commit SHA in `ref`. Either setting is called a pin. A branch or tag in `ref` is not a pin, because devices follow that branch or tag. If `ref` is omitted, they follow the repository's default branch.

```json
{
  "source": "url",
  "url": "https://plugins.acme.example.com/claude/marketplace.json",
  "manifestSha256": "<hex SHA-256 of marketplace.json>",
  "installationPreference": "auto_install"
}
```